Corrupted data and frustrated agents are what the Zoom plugin's Contact Center lifecycle guide says follow when an app keeps global state. The cause lies in how Zoom Contact Center works: agents can have several active engagements and move among them, and one app instance may keep running as the context on screen changes. The alternative to global state is engagement-scoped state, kept separately for each engagement, and the situation that demands it is called engagement switching.